Prompt caching on Claude Mythos 5.1 has three prices. A 5-minute cache write costs $12.50 per million tokens, a 1-hour cache write costs $20 per million tokens, and a cache read costs $0.25 per million tokens. For comparison, the model's base input price is $10 per million tokens. The cache read figure should not be assumed for other models, since read pricing differs by model.